A freelance web developer named Tunde has three things on his list this morning. A client's checkout form has a bug, he doesn't understand a function that a previous contractor wrote, and his routine for getting changes ready feels clumsy. He wonders whether he needs a different tool for each one.

One tool covers all three: Claude Code, Anthropic's terminal-based coding assistant. Claude Code can edit files and fix bugs, which addresses the checkout form. It can answer coding questions, so Tunde can ask what the inherited function does. It also helps with development workflows, the third item on his list. Working from his command line, he can ask Claude Code for each kind of help in turn, whether that is a change to a file, an explanation or assistance with his workflow.